**OSS Compliance Checker and IP Clause Reviewer**

The OSS Compliance Checker (OSS is open source software) is an agent in the `ip-legal` plugin of Anthropic's Claude for Legal repository. It classifies open source licenses against the user's deployment model. The IP Clause Reviewer in that plugin reviews assignment, ownership, license grants, warranties and indemnities. The first command below runs the Checker and the second runs the Reviewer:

```
/ip-legal:oss-review
/ip-legal:ip-clause-review
```